**`zoom` (Claude Messages API browser toolset)**

`zoom` is a browser toolset action in the Claude Messages API that returns a cropped screenshot of a viewport region, scaled up for closer inspection. It is useful for small icons, buttons or text. The `region` field is an array of exactly four numbers in the order [x0, y0, x1, y1], measured in the same viewport-pixel space as a full screenshot. An example input:

```json
{"region": [100, 50, 400, 200]}
```